A corporate paralegal is preparing a company sale. She has to organize the workspace where bidders will read documents, keep up with their questions, and pull details from files stored elsewhere.

Two MCP connectors, which link Claude to software that legal teams use, cover deal rooms and transaction documents in Anthropic's article "Claude for the legal industry." The Datasite connector links Claude to a Datasite virtual data room, the secure workspace used for M&A deals. Through it, Claude can set up folder structures, invite users, search documents, track buyer Q&A and audit data room readiness.

The Box connector handles content stored in Box. It lets Claude search and access files, query documents, create or update content and extract metadata fields, while enforcing existing Box security and access policies.